**Invalid codes in the Prior Authorization Review skill**

The Prior Authorization Review skill in anthropics/healthcare treats an invalid ICD-10 diagnosis code or CPT/HCPCS procedure code according to rubric.md, its decision policy file. Under that rubric, an invalid code results in an automatic PENDING status, in order to request code clarification or a corrected submission. The user is offered three options:

1. Provide a corrected code and retry validation.
2. Continue, with a PENDING recommendation.
3. Abort the review.